**Q: I'm new to this. What sort of things does Claude's legacy memory actually hold on to about me?**

Claude's legacy memory, still used by a small number of Team and Enterprise organizations, focuses on work-related context that helps it collaborate with you. That covers four areas:

- Your role, projects and professional context
- Communication preferences and working style
- Technical preferences and coding style
- Project details and ongoing work

You'll see this information in your memory summary, which is a synthesis of key insights from chats outside of projects, or in a project summary, which is the dedicated summary that each project keeps in its own separate memory space.